A Go developer working on a property-management assistant adds debug output that prints each incoming job in full. She also saves job details to a volume that all her containers mount. Her tools run in self-hosted sandboxes for Claude Managed Agents (beta).

Both habits can expose a credential. Each work item claimed by her worker, the process that polls the environment's work queue, can carry a per-session secret. The field is `Secret` in Go and C#, and `secret` otherwise. The worker uses it in place of the environment service key (`ANTHROPIC_ENVIRONMENT_KEY`).

Three handling rules apply:

- Pass `Secret` only into the sandbox that serves that session.
- Keep it out of images and shared volumes.
- Never log it.

So she strips the field from her debug output, stops writing it to the common volume, and hands it directly to the one sandbox running that session.